# Interview Practice: Anthropic Java SDK on AWS

Four prompts for a mock interview, each with the points that a strong answer covers.

**"We are on AWS. How many backend classes might apply to us?"**
Three. A backend is the platform-specific class given to the client builder. Amazon Bedrock has two, both inside `com.anthropic:anthropic-java-bedrock`: `BedrockMantleBackend` targets the `bedrock-mantle` endpoint, while `BedrockBackend` targets the `InvokeModel` API on `bedrock-runtime`. The third, `AwsBackend`, serves Claude Platform on AWS and lives in a separate artifact, `com.anthropic:anthropic-java-aws`.

**"What must the environment supply for `AwsBackend.fromEnv()`?"**
The `ANTHROPIC_AWS_WORKSPACE_ID` variable, plus a region and credentials that the AWS default region/credential chain can provide. Listen for the candidate to add that this backend is available in beta.

**"You need a response header, but your call returns only a `Message`."**
Insert `withRawResponse()` before the method. It works for any HTTP method call and exposes headers, the status code and the raw body:

```java
HttpResponseFor<Message> message = client.messages().withRawResponse().create(params);
Headers headers = message.headers();
int statusCode = message.statusCode();
Message parsedMessage = message.parse();
```

The last line shows that the typed object is still within reach.

**"The SDK throws because of the Jackson version. Would you turn the check off?"**
Only under one condition. Jackson is the SDK's JSON library, and `checkJacksonVersionCompatibility` on `AnthropicOkHttpClient` or `AnthropicOkHttpClientAsync` disables the version check. It is intended for someone who received the exception and is certain that the installed version is compatible. A complete answer includes the warning: once the check is disabled, there is no guarantee that the SDK works correctly.